Claude Sonnet 5.6 supports mid-conversation system messages, the `role: "system"` entries appended to `messages[]` in the Claude API, with one position to avoid. When such a message comes right after a question that asks only for a calculation's result ("Number only"), Claude Sonnet 5.6 can skip thinking and get the result wrong. The fix is to move that text out of the system message and into the user message, placed before the question.